**Notifying the user from a Claude Code hook**

A desktop notification, a new window title, or a bell can all be triggered by a Claude Code hook, a handler that runs at a session event. The hook does this by returning the `terminalSequence` field. Showing the user a message takes another route, and that route depends on the event, since certain events drop the message or send it somewhere else. The field for such messages is `systemMessage`.